Someone writing a skill for a Claude Cowork plugin has to decide where each kind of content belongs. Working examples have a home in `examples/`, detailed reference material has one in `references/`, and what stays in `SKILL.md` is the core knowledge. This three-part arrangement is called progressive disclosure, and it is listed among the best practices of create-cowork-plugin, the skill in Anthropic's knowledge-work-plugins GitHub repository that walks users through creating a plugin from scratch.